A newspaper publisher is building a small internal web form where desk editors request Claude access for reporters. The developer filled the form's access-level dropdown with the names she knew from a side project: `user`, `claude_code_user`, `developer`, `billing` and `admin`. The publisher's account, however, is a Claude Enterprise (claude.ai) organization.

Those five names are the organization roles of Claude Console organizations. Claude Enterprise organizations have a different set, and through the API only two roles can be assigned there: `user` and `managed`. The dropdown should offer just those two values.

The form's backend can use the members and invites endpoints, which Claude Enterprise supports. It calls them with a scoped key that the organization's primary owner creates in claude.ai with the matching scopes, and not with an `sk-ant-admin` key.